**Q: I'm running an agent with the Claude Agent SDK in TypeScript and want its status messages to show up in our team's Slack. What's the simplest way?**

Register a hook (a callback the SDK runs on an agent event) for the `Notification` event. It needs no matcher. First create a Slack incoming webhook URL by adding an app to your workspace and enabling incoming webhooks. The callback casts its input to `NotificationHookInput` and POSTs the `message`, prefixed with `Agent status:`, and Slack shows it in the channel the webhook targets.

```typescript
import { query, HookCallback, NotificationHookInput } from "@anthropic-ai/claude-agent-sdk";

const notificationHandler: HookCallback = async (input, toolUseID, { signal }) => {
  const notification = input as NotificationHookInput;
  try {
    await fetch("https://hooks.slack.com/services/YOUR/WEBHOOK/URL", {
      method: "POST",
      headers: { "Content-Type": "application/json" },
      body: JSON.stringify({ text: `Agent status: ${notification.message}` }),
      signal
    });
  } catch (error) {
    console.error("Failed to send notification:", error);
  }
  return {};
};

for await (const message of query({
  prompt: "Analyze this codebase",
  options: { hooks: { Notification: [{ hooks: [notificationHandler] }] } }
})) {
  console.log(message);
}
```